**Q: Can my MCP server just send a form prompt to every client and let the ones that can't handle it ignore it?**

No, check the client's declared capabilities first. Under the MCP 2026-07-28 specification, a server asks for more input by returning an `InputRequiredResult` whose `inputRequests` field maps identifiers to requests for the client to fulfill. Servers MUST NOT send `inputRequests` that the client has not declared support for in its capabilities.

A form prompt is an elicitation. If a client does not declare support for `elicitation`, the server MUST NOT include any `elicitation/create` requests in `inputRequests`. Elicitation is only one example: the rule covers whatever the server places in that field, so each request it includes has to be one the client has declared support for.